**My habit after a broken Helm install is to uninstall and start clean. Any reason not to do that with the Managed Agents sandbox chart?**

There is a good one. When you're reinstalling the self-hosted Claude Managed Agents sandbox chart on GKE after `v1alpha1` was removed, `helm uninstall` deletes the sandboxes' network policies, which the reinstall is designed to keep. Don't run it after a failed install.

Fix whatever caused the failure, then repeat the whole step from the release archive's top directory with your environment's own namespace, release name, values files, and `--set` options:

```bash
kubectl -n cma delete sandboxtemplates,sandboxwarmpools --all
kubectl -n cma delete secret -l owner=helm,name=cma
helm install cma kubernetes/chart --namespace cma -f cma-values.yaml --wait
kubectl -n cma rollout restart deployment
```

If the only conflict reported is on `.spec.replicas`, add `--force-conflicts` to the `helm install` line.